# Briefing: Reading a policy-monitor Sweep Report

**What it is.** The policy-monitor skill of the privacy-legal plugin (anthropics/claude-for-legal on GitHub) can sweep a team's saved outputs, such as privacy impact assessments and data processing agreement reviews, to find where the privacy policy has fallen behind practice. Results follow a template titled "Privacy Policy Monitor — Sweep Report".

**The top of the report.** After a work-product header and the title, three lines summarize the run:

```markdown
**Date:** [date]
**Outputs scanned:** [N files] | **New since last sweep:** [N files]
**Gaps found:** [N] REQUIRED | [N] ADVISABLE
```

Four sections follow: REQUIRED updates, ADVISABLE updates, No action needed, and Next steps.

**Entries for gaps.** Each REQUIRED gap has five fields: the file or output type that triggered it, a plain description of the new practice, a quote of the current policy (or "No coverage"), a statement of what is missing or inconsistent, and suggested language that names the policy section to add it to. An ADVISABLE gap has four: its source, a description, the current policy quote (or "Silent"), and suggested language.

**Clean files.** Outputs that were scanned and showed no gaps are listed under "No action needed". The list confirms that those files were reviewed.

**What the reader does next.** The closing checklist says that every REQUIRED update needs a decision before the associated feature or processing goes live, or immediately if it is already live. ADVISABLE updates carry lower urgency but are worth addressing at the next policy refresh. The last item gives the date of the next scheduled sweep.